**How far can plain flags take me in `ant` before I need a body document? Objects? Lists?**

Both work, as long as the values stay short. In the `ant` CLI, a scalar field maps directly to a flag, such as `--title` or `--environment-id` on `ant beta:sessions create`. A structured field accepts strict JSON or a relaxed YAML-like syntax in which keys are unquoted and quotes around strings are optional. For arrays, repeat a repeatable flag: each `--tool` or `--event` appends one element.

```bash
ant beta:agents create \
  --name "Research Agent" \
  --model '{id: claude-opus-5-6}' \
  --tool '{type: agent_toolset_20260401}'
```

Agents and sessions are beta resources, which explains the `beta:` prefix. Nested or multiline bodies are better passed as a JSON or YAML document on stdin.